**Q: Our company is a Zoom partner, and I'd like to pull quotes, orders, invoices and pricing into an internal dashboard. How much of that can one read scope reach?**

All four are within `zoom_commerce:read:admin`, the classic OAuth scope described as "Zoom commerce API read access for account admin". The scopes reference in the Zoom plugin from Anthropic's knowledge-work-plugins repository lists it under ZoomCommerce. Its APIs retrieve a Zoom partner's quotes, orders, deal registrations and the campaigns a deal registration can be associated with. They also return paid and trial subscriptions, subscription changes or versions, and associated accounts. For distributors or resellers, they fetch invoice details and billing documents, with a PDF available by billing document ID. Files attached to a quote or deal registration, the product catalog, and the pricebook as a downloadable file are covered too.